**I keep tool descriptions to five words on principle. Does that hurt when Claude processes results in a script?**

It can. In programmatic tool calling on the Claude API (code execution tool `code_execution_20260120` or later, on supported models such as `claude-opus-5-6`), the more detail a description gives about output format and schema, the better Claude handles the response in code. If the description says the tool returns JSON, Claude attempts to deserialize and process it. A fuller description:

```json
"description": "Execute a SQL query against the sales database. Returns a list of rows as JSON objects."
```

That supports Python like this in Claude's script:

```python
rows = json.loads(await query_database({'sql': '<sql>'}))
top_customers = sorted(rows, key=lambda x: x['revenue'], reverse=True)[:5]
```

Describing fields such as `revenue` tells Claude more about the schema that this code depends on.